**Reading my Claude Managed Agents transcript view, should I render span events as chat bubbles, like agent replies?**

No. In Claude Managed Agents (beta), span events are observability markers that wrap activity so you can track timing and usage. The agent's response content arrives in other events, such as `agent.message`, so a timing or usage panel suits spans better than the conversation view does.

There are five span types in two groups. Model inference calls get a pair, `span.model_request_start` and `span.model_request_end`. The evaluation of an outcome, which is a goal you define for the agent to work toward, gets three: `span.outcome_evaluation_start`, `span.outcome_evaluation_ongoing` and `span.outcome_evaluation_end`.